**Worked example: a readiness handoff for Claude CMEK with Azure Key Vault**

Priya administers her company's Claude Platform organization, and Tomás runs its Azure tenant. Before creating a customer-managed encryption key (CMEK), each checks one side.

**Priya, in Claude.** She is an Organization Admin, the role that Claude Platform requires; on Claude Enterprise she would need to be an Owner or Primary Owner. She confirms three things about the organization: CMEK is turned on, the Compliance API is on, and Anthropic has approved it for Access Transparency.

Tomás will create the key, so he needs the Anthropic organization ID. Priya copies it from the Organization settings page in the Claude Console. The other place to find it is the **Organization and access** page under **Organization settings** in claude.ai. She sends the bare UUID in lowercase, leaving off the `org_` prefix, and it later fills the key's tag, `anthropic-org-<ORGANIZATION_UUID>=true`.

**Tomás, in Azure.** He can create keys in the vault and assign RBAC roles on it. Creating a service principal in the Entra tenant is a separate permission, which he has as Cloud Application Administrator. Application Administrator or an equivalent custom role would serve as well.

He then reviews the vault's properties. `enableRbacAuthorization` is `true`, as required. `enablePurgeProtection` comes back `null`, and it must be `true`, so he tells Priya that purge protection cannot be turned off again and enables it before doing anything else.

His last finding is that the vault has no diagnostic setting for the `AuditEvent` log category. He adds one, since Anthropic's operations on the key would otherwise leave no audit trail.